**Q: Queue depth keeps climbing. Does that by itself mean the merge queue has stalled?**

Not according to the fictional example merge-queue reference in Anthropic's On-Call Kit (anthropics/oncall-kit). It reads depth together with throughput. Depth growing while throughput stays normal is an arrival wave, and depth growing while throughput falls is a real stall. The example query compares the two measures over the last 6 hours against the previous day:

```
(query: {{metrics}} → mq.depth, mq.merges_per_hour, last 6h vs yesterday)
```

`{{metrics}}` is a capability placeholder and names no vendor. In the kit, a generated file called `STACK.md` maps each capability to the tool that the team's channel actually has connected.